**Odd one: our Activity Feed has a few entries dated before we ever turned on the Compliance API. Is history being backfilled?**

No. The Compliance API Activity Feed does not backfill. Recording starts when the Compliance API is first enabled for your organization, and activity from before that point is not added later. The one exception is Access Transparency. For an organization enrolled in Access Transparency, those events are recorded even while the Compliance API is off, so the feed can contain some that predate the first enablement. Check whether your organization is enrolled, since that would account for the early entries. Other activity from before enablement, such as chats and file uploads, will not appear.